**PowerShell profile changes don't reach Claude Desktop**

On Windows, Claude Desktop doesn't read PowerShell profiles. A folder that you add to the program search path in a profile is therefore not picked up by local Claude Code sessions in the Code tab. To let those sessions find a program such as `npm`, change `PATH` in the Windows user or system environment variables. Quit Desktop and open it again afterward.